Valves in a commercial greenhouse are opened and closed by an agent built on the Claude API. Its developer wants to see whether the agent's long instructions are served from the prompt cache, and her first idea is to replay this morning's "water bay four" request twice against the live controller.

Replaying one representative request twice, byte-identical, and comparing usage is a cache probe, and it is the right test when no usage history exists. The target is the problem. A probe may execute the project's tools, and these tools mutate state: a run could really open the valves. When the probed request's tools change things, point the probe at a scratch environment, here a simulated controller, and keep the request itself representative. The run still spends real tokens, and a zero `cache_read_input_tokens` on the second request still means failure.